**Which Google Cloud setup applies to Claude Code?**

Who manages the service decides which Claude Code setup to follow on Google Cloud. When Google manages it, the offering is Google Cloud's Agent Platform, previously known as Vertex AI, and Claude Code has a dedicated configuration for it. When Anthropic runs the Claude API and requests pass through the customer's Google Cloud project, the offering is Claude Models on Google Cloud (Anthropic managed). These are two distinct offerings, and the Anthropic-managed steps are not meant for Agent Platform users.